**`allowedWorkspaceFolders`, security controls, and design exports before migrating**

`allowedWorkspaceFolders`, if an organization sets it, is a folder list that admins check before the configuration change that moves Claude Desktop from a cloud provider to Claude Enterprise. The key also applies in Claude Enterprise and limits which folders the migration brings. Two other tasks belong to the same preparation. Admins replace the cloud provider security controls that stop applying, and, when everyone is being moved to Claude Enterprise, users export the designs and slide decks they need to files before the change.